**Q: A colleague told me the Reco connector for Claude has a tool for posture score history, not just the issues themselves. Is that true?**

Your colleague is right. The tool list on Reco's Claude marketplace listing includes `list_posture_score_history`. It is one of five tools whose names refer to security posture:

- `list_posture_issues`
- `list_posture_checks`
- `list_posture_entities`
- `list_posture_issues_comments`
- `list_posture_score_history`

By their names, the five cover posture issues, checks, entities, comments on issues and score history. They are part of Reco's MCP server, which connects Claude to a customer's Reco tenant. Posture issues are also among the kinds of live security data that the listing says can be queried in plain language.